**Q: Once a Claude Code session in our self-hosted environment ends, does its token stop verifying? Is there a revocation list I should poll?**

Neither. Verification of the `CLAUDE_CODE_SESSION_ACCESS_TOKEN` JWT is offline: your service checks the signature against Anthropic's published keys (the JWKS endpoint), and a token that passes stays valid until its `exp` timestamp, whatever has happened to the session since. Anthropic doesn't publish a revocation feed for session tokens.

The default lifetime is four hours and the maximum is eight, so a token can keep verifying after its session is over. Bound anything you derive from it accordingly, for example by making issued credentials expire at `exp` or sooner. Self-hosted environments are in public beta on Team and Enterprise plans.